`registration_pending` is the `error_code` that accompanies an HTTP 503 from Create Plugin Version (`POST /v1/organizations/plugins/{plugin_id}/versions`) in the Claude Plugins API. It means the uploaded version was stored but is not yet usable. A later version create on the same Plugin completes it. The Plugins API is available only to Claude Enterprise organizations, not to Claude Console organizations or organizations with HIPAA readiness enabled.